To let particular people view a Claude conversation on claude.ai on the web, type their email addresses (one or several) into the People with access field and click "Send." That field sits in the share dialog. Open the chat and reach the dialog by clicking "Share" at the upper right or, when that button is missing, by choosing "Share session" or "Share chat" from the arrow beside the chat's title. Invites are capped per day, so a user who sends too many sees a message in the dialog and has to retry later.